**Speeding up prompt evaluation without hitting rate limits**

Concurrency makes a prompt evaluation finish sooner, but rate limit errors are the risk to manage. Claude Academy's "Claude with Amazon Bedrock" course recommends beginning low, around 3, and tuning the number to fit your API quota. The setting is `max_concurrent_tasks`, passed to the constructor of `PromptEvaluator`, the course's Python class that takes care of generating datasets and model grading:

```python
evaluator = PromptEvaluator(max_concurrent_tasks=5)
```